A client watching a Claude Managed Agents (beta) session stream won't see usage totals tick in at fixed intervals, since no timer drives them. A fresh snapshot shows up right before the session turns idle, no matter why it stopped, and another is sent whenever a thread is paused by the session's budget (its spending cap). In both cases the event that carries the cumulative totals is `session.usage`.